Two colleagues at a media agency disagree about their Zoom bot. One wants to stream speech into a model while the call is happening. The other only wants finished video files and a transcript the next morning.

The Zoom plugin's `meeting-sdk/linux` skill gives a rule for each of them. Raw recording is the choice when the bot must own the PCM/YUV media, meaning the raw audio and video, or must feed an AI pipeline directly. Cloud recording plus webhooks is the choice when the requirement is MP4, M4A and transcript assets that Zoom manages and that are available after the meeting.

So the first colleague's plan calls for raw recording through the Zoom Meeting SDK for Linux, started with `StartRawRecording()`. The second colleague's plan calls for cloud recording, with the `zoom-webhooks` skill added for retrieving the files once the meeting ends.